**The Scheduled tasks page in Claude Code Desktop**

The **Scheduled tasks** page of the Claude Code Desktop app shows two kinds of task in one list: local scheduled tasks, which run on the user's machine, and cloud scheduled tasks, which were formerly called routines. Some installs of the app still use the earlier naming. There, the sidebar entry reads **Routines** instead of **Scheduled**, and the button for adding a task reads **New routine** instead of **New task**.